When an AI's replies to a scientist sound generic, a likely cause is missing context, since AIs tend to answer generically when they know nothing about the person's work. Supplying your research, your methods and your goals addresses this, and the context should be set up to carry over from one session to the next. This guidance comes from Claude Academy's beta course AI Fluency for Scientists, in the lessons titled "Give AI the context and goals it needs".